# Questions and Answers: Boundaries and Checks in "The AI Investment Firm"

Several strategy entries in Anthropic's guide "The AI Investment Firm" describe a separation, a limit or a check. These answers cover four of them.

**Do teams at a multi-manager firm share Claude's context?**
For fundamental long/short and multi-manager firms, the guide has skills and memory kept separate for each pod (an individual investment team), so each team's context stays its own. The recommended first uses at these firms are coverage models in Excel, overnight earnings work and the portfolio manager's morning brief.

**Do agents sit in the latency-critical path at a high-frequency trading firm?**
They do not. For market making and high-frequency trading, the guide says, "Agents stay out of the latency-critical path." It recommends starting Claude on engineering, incident investigation and post-trade analysis, and the distinctive process is forensics over logs and tick data.

**What happens before a digital asset transaction is signed?**
Unsigned transactions are decoded and simulated so that signers can see what they're approving. The guide also has on-chain data handled like any other market data. Its starting points for digital asset firms are engineering, smart-contract review and exchange-versus-chain reconciliation.

**How are a borrower's amendment and waiver requests handled in private credit?**
Each one is read against the original terms, as part of covenant and borrower monitoring across the book. A covenant is a condition in a loan agreement. The guide suggests private credit firms begin with financial spreading (putting financial statements into a standard format), the credit model and the credit memo.